**Opening Claude Code's `/login` on your gateway's address**

An administrator who wants developers to reach the company's Claude apps gateway (Anthropic's self-hosted SSO gateway for Claude Code) without typing a URL can prefill it. With the right managed settings, running `/login` lands on the **Cloud gateway** screen, a single Enter starts the connection, and the developer still reviews the first-connect TLS fingerprint. The prefill comes from `forceLoginMethod` and `forceLoginGatewayUrl`, which ship with a third key, `parentSettingsBehavior`, in the managed settings file for each operating system, pushed by MDM or written to disk:

```json
{
  "forceLoginMethod": "gateway",
  "forceLoginGatewayUrl": "https://claude-gateway.internal.example.com",
  "parentSettingsBehavior": "merge"
}
```